**One bad tool schema fails a whole Claude Code request**

When Claude Code sends tools to the Claude API, each tool's `input_schema` has to pass the API's JSON Schema validation. A single schema that isn't valid under draft 2020-12 gets the full request rejected with a 400 status. The API identifies the offending tool only by where it sits in the request's tool list, placing that number after `tools.` with no name attached. Claude Code displays the result like this:

```text
API Error: 400 ... tools.N.custom.input_schema: JSON schema is invalid
```